Two exports whose date ranges barely meet should not be joined in the first place, and a gap in dates should be looked for before any other kind of join failure is reported. An unnoticed window gap creates apparent mismatches across every key at once. The no-join rule for windows that do not overlap meaningfully comes from the shared `absent-is-not-zero.md` file of the Claude for Manufacturing plugin, and the data-consolidate skill cites it when telling Claude to check Class 7, the date-window mismatch, first.